A travel-itinerary agent starts reporting errors whenever it searches the web, though the session keeps running and nobody has touched the agent's configuration.

The cause may be an organization setting. On the Capabilities page of the Claude Console (`https://platform.claude.com/settings/capabilities`), an administrator can turn off web search or web fetch, or restrict their domains. Those choices also apply inside Claude Managed Agents (beta) sessions.

When a tool is off, each call to it gives the agent an error result and the session carries on, which matches this symptom. Domain restrictions work differently: a search result or fetched URL has to pass two filters, the organization's restrictions and the tool's own domain lists. A hotel site in the tool's `allowed_domains` still fails if the organization's restrictions exclude it. The developer should ask an administrator to check that page.